Two signs confirm that Claude's PR Steward is working for a newly listed bot: a comment headed **Claude PR Steward** and the `claude-pr-steward-watching` label. To produce them, choose one of the bot's open pull requests that is not a draft and doesn't have auto-merge on. A repository's first `steward:` block in `.claude/skills/steward/SKILL.md` needs up to an hour on the default branch before this test, and **Steward** must be **On** or **On (including drafts)**. Then, using an account with write access, comment `@claude steward`.